Headquarters allows a few network domains for Claude Code, and a regional office's policy allows others. The regional policy also sets a stricter switch than headquarters does. The regional administrator wants to predict which values win once both policies apply together.

With the managed setting `managedSourcesBehavior` set to `"merge"` (Claude Code v2.1.242 or later), the kind of key decides. List keys, such as `permissions.allow` and `sandbox.network.allowedDomains`, combine entries from every source, so both sets of domains apply.

Locks are boolean or enum keys such as `allowManagedPermissionRulesOnly`, `permissions.disableBypassPermissionsMode`, `availableModelsMatch` and `crossSessionInbound`. They take the strictest value any source sets, so the regional office's stricter lock holds even from a lower source. When no source sets a strict value, a looser value applies only from the highest source. Merging is appropriate only when developers can't create or edit an MDM policy or managed settings file.